**Where does Claude Desktop's model list come from when it signs in through a Claude apps gateway? We blocked a model and I want to know if it's left out.**

The gateway builds the list from `availableModels` in the `cli` or `code` block of the policy that matches the user, and sends it in the bootstrap response, the configuration Claude Desktop fetches from `/user/bootstrap`. Models that the policy blocks through `deniedModels` or `availableModelsMatch: exact` are left out of that list. The filtering depends on the server version: it requires Claude Code v2.1.299 or later on the gateway server. If a blocked model still appears in Claude Desktop's list, check which version the gateway server runs.